**Worked example: two requests to the Pages Router signature endpoint for the Zoom Video SDK**

The Zoom plugin for Claude shows a Next.js Pages Router endpoint, `pages/api/signature.ts`, that issues session signatures for the Zoom Video SDK. A signature is a JWT (JSON Web Token) produced on the server. The handler is typed with `NextApiRequest` and `NextApiResponse`.

*First request: a GET.* It is stopped by the method check at the top of the handler and receives status 405:

```typescript
if (req.method !== 'POST') {
  return res.status(405).json({ error: 'Method not allowed' });
}
```

*Second request: a POST.* The handler takes `topic` and `role` from `req.body` and then computes the token's two timestamps:

```typescript
const iat = Math.floor(Date.now() / 1000) - 30;
const exp = iat + 60 * 60 * 2;
```

Suppose `Date.now()` returns 1700000000500. Dividing by 1000 and rounding down gives 1700000000, the Unix time in seconds. Subtracting 30 makes `iat` 1699999970. The expression `60 * 60 * 2` equals 7200 seconds, so `exp` is 1700007170 and the token spans 2 hours counted from `iat`.

Both values go into the payload object, which is signed with the `jsrsasign` library, imported as `KJUR`. The HS256 algorithm appears in the header and again as the first argument, and the last argument is the SDK secret from the environment:

```typescript
const header = { alg: 'HS256', typ: 'JWT' };

const signature = KJUR.jws.JWS.sign(
  'HS256',
  JSON.stringify(header),
  JSON.stringify(payload),
  process.env.ZOOM_SDK_SECRET!
);

res.status(200).json({ signature });
```

The caller receives status 200 and a JSON object whose single field is `signature`.